Slightly above the bar and slightly below it are handled alike when Claude API configurations, meaning combinations of model, effort and thinking, are scored on an eval. If the point estimate sits within the noise (the gap between two identical baseline runs), no verdict is given yet and one more pass over the tasks follows. Should the estimate stay inside the noise, the report calls it neither a pass nor a miss. A measured latency search labels that result "undecided".